A developer added his own connector to Claude for his team's build server and gave it a long name full of punctuation. He then asked Claude for a build-status tile on his iPhone Home Screen, and its card says it "Can't reach" the connector.

The tile is a custom widget in Claude for iOS, in beta on the Pro, Max, and Ultra plans. When the card says it "Can't reach" a connector you added yourself, the fix is to give the connector a short, plain name and try again. He might rename his to "Builds."

His fallback idea is pointing the widget straight at a site that requires a key. That may not work, because some widgets can't use sites that need a key.